Someone checking what Anthropic's cyber programs require should look for two separate articles on the Claude Help Center, because each program has requirements of its own. One article sets out security requirements for the Cyber Verification Program, and another sets out requirements for the Anthropic Cyber Defender Program. A third security program, the Model Safety Bug Bounty Program, is listed alongside them. All three programs appear in the Help Center collection named Safeguards.